**Q: What is the draft-content skill in Anthropic's marketing plugin actually for?**

A: It writes first drafts of marketing content. The draft-content skill belongs to the marketing plugin in Anthropic's GitHub repository anthropics/knowledge-work-plugins, and it covers six kinds of content: blog posts, social media posts, email newsletters, landing pages, press releases and case studies. Drafts come with formatting suited to the channel and with SEO (search engine optimization) recommendations. The skill's description lists three occasions for using it: when you are writing any marketing content, when you need headline or subject line options, and when you are adapting a message for a specific platform, audience and brand voice.